**Q: With /client-comms-log in Anthropic's legal-clinic plugin, I assumed I have to create the log file myself and that new entries go at the bottom. Is that how it works?**

Neither assumption holds. The skill keeps each case's log at `~/.claude/plugins/config/claude-for-legal/legal-clinic/client-comms/[case-id]/log.md`, and if that file doesn't exist, the skill creates it with this header template:

```markdown
# Communications Log — [case name]

**Case ID:** [case-id]
**Client:** [name]
**Opened:** [YYYY-MM-DD]

Append-only. Most recent at top.

---
```

The header records the case name, case ID, client and opened date. As for order, new entries are prepended rather than placed at the end, so the most recent communication comes first when you open the file. The log is still append-only in the sense that entries are added and existing ones stay unchanged.